**Q: What earns a Critical rating in `/oss-review`?**

A: Three situations do, under the `/oss-review` skill in Anthropic's claude-for-legal ip-legal plugin, which checks open source license compliance. The first is strong copyleft (licenses with broad source-disclosure duties) in a deployment that triggers it, such as GPL in a distributed binary or AGPL in a SaaS product. The second is a non-OSI license, meaning source-available rather than open source, that the business model actually conflicts with, such as SSPL while the company is building a managed service. The third is a package whose license cannot be determined when that package is load-bearing. Each of these is marked 🔴 Critical, the top of the skill's four severity levels.